**Tying a browser conversation to its agent session**

A chat app backed by an agent needs to know which agent session each conversation belongs to. One answer is to make the two identifiers the same string: the conversation's ID is a Managed Agents session ID, copied without change. That ID fills the last part of a durable DM thread ID shaped as `web:{userId}:{conversationId}`, and each browser conversation is one such thread. This is the design of the Chat SDK × Claude Managed Agents quickstart, found at `managed-agents/chat-sdk` in anthropics/claude-quickstarts, which uses the web adapter of Vercel's Chat SDK.